Nobody at a podcast-transcription startup noticed Anthropic's latest investigation request for four days. The team wants a page as soon as such a file lands in S3, with no changes to the bucket itself.

Enterprise Frontier Safeguards (beta) on Claude Platform writes these Safety Case files to `review-cases/` and Safety Notice files to `review-notices/`. On Amazon S3, two methods leave the bucket untouched:

* **Scheduled listing.** A recurring job lists both prefixes with `ListObjectsV2`, compares the result with the previous run's list, and alerts on each new object.
* **CloudTrail.** Turn on AWS CloudTrail data events for the two prefixes, then match `PutObject` and `CompleteMultipartUpload` in an Amazon EventBridge rule.

The EventBridge rule can match one file more than once, since Anthropic can overwrite a Safety Case file, for example when the case closes. The handler should read `status` in the file before paging anyone.